Sending session events from a `limited` cloud sandbox is restricted in Claude Managed Agents (beta), in stages from December 14, 2026, and the rule catches more than calls written by hand. A component that reports tool results as session events hits the same errors: 400 if its credential comes from the session's organization, either 400 or 403 if another organization owns it. That component is a self-hosted worker placed inside the sandbox.